Before an appointment with a new specialist, a retired music teacher wants to look over her own medical history. She wonders whether she must first collect printouts from each clinic, and what form the information will take once it is gathered.

With the Flexpa connector for Claude, listed in the Claude marketplace, the retrieval is done by Flexpa. The order of steps matters. First she authorizes access; retrieval happens only after that authorization. Flexpa then pulls her health record directly from the source that holds it. Finally it returns the result as one normalized FHIR record, FHIR being the record format that Flexpa uses for what it hands back. "Normalized" means the data is put into a consistent form, so the same questions work across sources. She can then ask about her care in plain language against that single record.